**Final report of a `/math-proof:siege` run**

At the end of a run, the math-proof siege skill tells Claude to update state.md to "phase: finished" and reply to the user. The reply gives the location of proof.md, the number of rounds that ran and why the loop ended (the script's verdict line), and how many worker queries ran, how many were answered and how many ended partial. It also says in one line whether the goal was ever replaced or raised, and quotes the judge's Status paragraph from its finalize reply. The skill instructs Claude not to restate or assess the mathematics itself.